**Code review: tagging a Claude chat with an OpenTelemetry conversation ID**

A pull request against a Python chat service tries to group related Anthropic SDK spans. The existing client routes spans to a chosen tracer provider (the OpenTelemetry object that creates and forwards spans) and records prompts and responses:

```python
client = Anthropic(
    open_telemetry={"tracer_provider": provider, "traces": {"content_mode": "content"}}
)
```

The proposed change:

```python
chat = client.with_options(open_telemetry={"conversation_id": user_email})
```

**Comment 1: the other settings get replaced.** `with_options()` gives back a copy of the client, and the `open_telemetry` value it receives takes the place of the whole option. A dictionary holding only `conversation_id` does not carry over the `tracer_provider` and `content_mode` chosen above. Spread `client.open_telemetry` first and add the ID after it.

**Comment 2: the ID should not be an email address.** The SDK exports the conversation ID in both content modes, `metadata_only` as well as `content`. Personal data and secrets must stay out of it, whichever mode is active.

**Suggested version:**

```python
message = client.with_options(
    open_telemetry={**client.open_telemetry, "conversation_id": "conv_42"}
).messages.create(
    model="claude-opus-5-6",
    max_tokens=1024,
    messages=[{"role": "user", "content": "Hello, Claude"}],
)
```

**Comment 3: the approach itself is right.** `conversation_id` exists to link several calls into one conversation. The SDK writes the value to `gen_ai.conversation.id`, and there is no ID unless you supply one. Reuse the same value for every call in the chat. For services in other languages, the name is `conversationId` in TypeScript, Java and PHP, `ConversationId` in C#, `option.WithOpenTelemetryConversationID()` in Go and `.conversation_id()` in Rust.